**What's the overall order of operations for a Zoom Meeting SDK integration in Unreal?**

The Zoom plugin for Claude, located at `partner-built/zoom-plugin` in Anthropic's knowledge-work-plugins GitHub repository, includes an Unreal lifecycle workflow document in its Meeting SDK skill. It lays out a core sequence of five steps:

1. Initialize the plugin/wrapper during Unreal project startup.
2. Run the SDK init and auth sequence, using the JWT/signature path.
3. Go through the join/start flow.
4. Handle in-meeting events through the wrapper's event interfaces.
5. Clean up and release the session and its resources.

The first two steps prepare and authenticate the integration, the middle two cover entering and being in a meeting, and the last one closes the session out.